A freelance web developer builds a small panel meant to run inside Zoom meetings. She loads the Zoom Apps SDK with a script tag, and her page dies at once with a SyntaxError in Zoom's embedded browser.

The zoom-apps-sdk skill, part of the partner-built Zoom plugin in Anthropic's knowledge-work-plugins repository, warns about this. The CDN script defines `window.zoomSdk` globally, so declaring `let zoomSdk` redeclares it. The fix is a different variable name:

```javascript
// WRONG - causes SyntaxError in Zoom's embedded browser
let zoomSdk = null;
zoomSdk = window.zoomSdk;

// CORRECT - use different variable name
let sdk = window.zoomSdk;
```

The conflict applies only to the CDN approach. If she switches to the NPM package, the import creates a module-scoped variable and the name is safe:

```javascript
import zoomSdk from '@zoom/appssdk';
```